The owner of a small fabrication business wants new work orders pushed to Claude through an off-the-shelf automation service and asks what to expect before signing up.

This is Tier 5, a Zapier or iPaaS bridge, on the Claude for Manufacturing plugin's access ladder, which says four limits must be stated before building:

- **Cost.** A paid plan is required and pricing is per task, so cost scales with volume.
- **Coverage.** Only the triggers and actions the connector exposes are available, usually a fraction of the underlying API. A field missing from the connector isn't available at this tier.
- **Latency.** Polling means minutes, not real-time.
- **Data path.** Another vendor sits in it. In regulated manufacturing (aerospace, medical, defense), that is a security and data-processing question the customer's IT has to sign off on.

The skill supplies the Zap specification and a cost estimate; the customer builds it in Zapier's UI.